A newly created scheduled task, or a project that has a main chat, may begin with a safety check deciding most actions in place of a human. That is Auto mode, and Claude Desktop v19.56994.1 made it the starting mode for these cases on 2026-12-22, while leaving any mode chosen by a person untouched. It happens in third-party (3P) deployments where `autoModeEnabled` is `true`.